**Troubleshooting: a Claude API response ends in the middle of a sentence**

**Symptom.** After `max_tokens` was lowered to cut output costs, responses stop abruptly and carry `stop_reason="max_tokens"`.

**Cause.** The `max_tokens` parameter is a hard limit on the tokens generated in one response, and its value is never shown to the model. Claude therefore does not plan a shorter answer to fit. It writes, reaches the ceiling, and is cut off mid-thought.

**Fix, part one: restore the ceiling.** Work out the longest legitimate response your task can produce, add some headroom, and use that number. In this role `max_tokens` is a backstop that stops the occasional runaway job and leaves ordinary output alone.

**Fix, part two: constrain the answer in the prompt.** Since Claude chooses when to stop generating, output cost is controlled mainly through constraints that it can read. State the exact shape of a complete answer and include an example. This Python call for an insurance claim keeps a generous ceiling and asks for one line:

```python
r = client.messages.create(
    model=MODEL,
    max_tokens=4096,
    messages=[{
        "role": "user",
        "content": (
            f"Claim {claim['id']}: {claim['summary']}\n\n"
            "Respond with exactly one line and nothing else:\n"
            "DECISION: <APPROVE|DENY|SUPERVISOR|FRAUD> | AMOUNT: $<n> | REASON: <≤20 words>\n"
            "Example — DECISION: APPROVE | AMOUNT: $3700 | REASON: covered collision, "
            "clean history, within authority."
        ),
    }],
)
```

`MODEL` is your model string and `claim` is a dictionary holding the claim's ID and summary. The prompt now defines where the answer ends, and the 4096-token limit matters only if a job runs away.